**Timing of `preferredDisplayMode: "fullscreen"`**

`preferredDisplayMode` set to `fullscreen`, in `_meta.ui` of an MCP App's `ui://` resource, leads Claude to try once to move the view to the side panel. A view is one rendered instance of the app's UI. The attempt comes after the view has started and the tool call has returned without an error. Despite the value's name, the preference doesn't open the view full screen. The field is an extension outside the MCP Apps specification.